On her laptop, a game developer named Mei runs an asset build that prints pages of progress lines before failing at the very end. Claude keeps reporting on early output and never reaches the actual error.

For a failed command, Claude Code's Bash tool gives Claude a head-and-tail excerpt of roughly 10,000 characters once output exceeds that size. The excerpt is drawn from the first `BASH_MAX_OUTPUT_LENGTH` characters of the output, 30,000 by default, so an error beyond that point is missed. Mei can raise the environment variable as far as 150,000:

```
BASH_MAX_OUTPUT_LENGTH=150000
```

This approach applies only outside cloud sessions. If she has also set the `bashOutputMaxChars` setting, that setting overrides the variable.